`download_url`, the address from which a Zoom recording file is downloaded, often requires an Authorization header, according to the recording pipeline example in the Zoom plugin for Claude. For that reason the example's third step says to download recording files using authenticated requests. Its list of common pitfalls includes "Following `download_url` without attaching a bearer token," where a bearer token is the access credential carried in the Authorization header. The plugin is part of Anthropic's knowledge-work-plugins repository on GitHub.